A support operations lead named Dana sent one request that changed three Claude Tag settings on a Slack channel, and the response was an error. She now wonders whether two of the three changes went through, and she has started drafting a rollback step to repair a half-updated channel.

That step is unnecessary. The Claude API's beta Update Slack Channel endpoint, `POST /v1/organizations/claude_tag/slack_channels/{id}`, treats each request as all-or-nothing: if any value is refused, no setting in the request is stored. The acceptable values are discarded together with the refused one.

Dana's fix is to correct the refused value and resend all three changes, not just the one that caused the error. The guarantee covers the settings within a single request, so changes that belong together should travel in the same `settings` object.